**Hosted web search tool: encrypted fields**

The Claude API's hosted web search tool returns results with encrypted fields that only the API can read. If a later request replays content that the API is unable to decrypt, such as content produced for a different organization, the API refuses that request. In Claude Code, the refusal is a 400 error with a wording such as ``Invalid `encrypted_content` in `search_result` block``.